Forecasting and tracking costs is the focus of one partner integration for the Claude API, the cloud intelligence platform CloudZero. Teams that look for a FinOps platform have two choices among the partners. Observability of LLM cost and usage comes from Vantage, and management of cloud and AI costs comes from Harness. All three integrations are ready to use without custom code.